An e-commerce helper has three parts: live chat, an older module written against the OpenAI SDK, and an overnight bulk job that rewrites product descriptions. The team wants merchants' own Claude accounts to cover all three.

Linked billing, in beta on Claude Platform OAuth, charges Claude API requests to a customer's organization, but only on certain endpoints. Live chat works, since the Messages API (`/v1/messages`) can bill a customer unless the request uses billable code execution. The older module also works through OpenAI SDK compatibility (`/v1/chat/completions`). The overnight job doesn't if it runs on Message Batches, and Claude Managed Agents can't bill a customer either. The team sends batch requests without `billing_policy`, or with `bill_to` set to `self`, and pays for them. If it wants another endpoint supported, it can ask Anthropic support.